A Python app might send requests to `claude-opus-5-5` and want any refusal retried on `claude-opus-4-8`. The request itself needs no retry logic. The fallback model is listed once on the Claude client, and `response.model` later reveals who answered. The class holding that list is `BetaRefusalFallbackMiddleware`, imported from `anthropic`, which provides client-side fallback in beta.

```python
from anthropic import Anthropic, BetaRefusalFallbackMiddleware

client = Anthropic(
    middleware=[BetaRefusalFallbackMiddleware([{"model": "claude-opus-4-8"}])],
)

response = client.beta.messages.create(
    model="claude-opus-5-5",
    max_tokens=1024,
    messages=[{"role": "user", "content": "How do I prevent buffer overflows in C?"}],
)
print(response.model)
```